# Questions about writing rules in a Claude Approvals policy file

**What is the least a rule in `.claude/approvals.yml` can contain?**
It needs `purpose`, a single line explaining why it exists, and `paths`, the patterns for the changed files it matches. It also needs one or more of `verdict`, `advisory`, and `findings`.

**Can I run a classifier without any rule depending on its answer?**
Yes. List it under `advisory`. To control who may close a finding that a classifier raises, use the `findings` map.

**Do a rule's classifiers start at once?**
By default they start in turn, because the file-level `run` key defaults to `sequential`. Set `run: parallel` to start them together, either at the top of the file or on one rule. A rule with no `run` key follows the file.

**What still counts after a push changes the diff?**
The `reuse` key, a condition or a map, sets which earlier approvals and classifier answers remain valid.

**How do I avoid repeating keys?**
Define values under the top-level `locals` map and list them in a rule's `use` key as `"@name"` items. Their keys are copied into the rule.

**How do I match Go files everywhere except `docs/`?**

```yaml
paths: ["**/*.go", "!docs/**"]
```

`**` crosses any number of folders, dot folders too, and has to stand as a whole segment, while `*` stays within one folder. The `!` pattern affects this rule alone, and it can't be the rule's only kind of pattern.

**What other pattern forms exist?**
`?` is any one character, `[ab]` is one character of a set, and `{a,b}` offers alternatives. For a whole folder use `infra/**`, since `infra` matches no file in it and `infra/` is refused.